The monday.com plugin for Claude Cowork has full read and write access to monday.com. It is therefore able to change monday.com content as well as look at it. OAuth is the authorization method that secures the connection, and the plugin's marketplace listing states the arrangement in one line: "Full read and write access via OAuth."